An Enterprise Owner, an admin or a member of a security team may need a path that runs from first reading about unified Claude to rolling it out fully. Unified Claude is the one experience that combines chat with Cowork. Claude Academy covers that whole span, for those three roles, in the collection called "Move your organization to unified Claude."